A cleanup of seemingly unused AWS resources can break an Amazon S3 bucket kept as customer-owned storage for the Enterprise Frontier Safeguards (EFS) beta. Turning off one resource, or marking it for deletion, causes both reading and writing on the bucket to start failing until that resource is restored. While the bucket exists, whether or not a workspace is currently using it, neither action should be taken on the bucket's KMS key.